**Where agency-wide settings live in Claude for Government**

An agency running Claude for Government has some decisions that cut across every team: how people sign in, which organization each user lands in, how seats get shared out, how much each organization may spend, and which product settings apply everywhere. Those decisions are made by tenant administrators, and the tool they use for them is the tenant admin portal.